`target`, `direction` and `hold` are the keys of the `goal` object in `_state.json`, the state file for hill-climbing a Claude-powered app against a fixed eval. They give the metric or perf field being optimized, which way it should move, and the metrics that must hold:

```json
"goal": {"target": "pass", "direction": "higher", "hold": ["cost_usd"]}
```

This example raises `pass` while holding `cost_usd`. With the goal recorded, `best` is picked against it and not blindly against the report's headline metric.